**How do I get instructions into Claude Code's system prompt? I'm calling it from a script.**

Use the `--append-system-prompt` flag. CLAUDE.md won't do this, because Claude Code delivers its content as a user message after the system prompt. The flag is how you place instructions at the system prompt level:

```bash
claude --append-system-prompt "Use 2-space indentation"
```

Since you pass the flag at launch, it suits scripts and automation like yours better than interactive use. For standing instructions in everyday interactive sessions, CLAUDE.md files are read at the start of every session without a flag.